**Q: I'm new to OAuth. When my SaaS app connects users to Zoom, I assumed Zoom holds the tokens and my app doesn't have to keep anything. Is that how the Zoom plugin's design works?**

No, your app keeps the tokens. In the architecture of "Building a SaaS App with Zoom OAuth Integration", a guide in the partner-built Zoom plugin in Anthropic's knowledge-work-plugins repository, the flow starts at the user's browser, goes to your SaaS app, then to Zoom OAuth, and then to the Zoom APIs. The SaaS app has its own database attached, and that database holds each user's tokens. Storing and refreshing those tokens securely per user is one of the app's stated jobs in the guide's meeting scheduling scenario.